To chat with Claude using the tools of a local MCP (Model Context Protocol) server, give the Python MCP tutorial client the full command that launches the server rather than just a path. With a Node.js server, that means `uv run client.py node /path/to/build/index.js`. With a Python server, it means `uv run client.py uv --directory /path/to/server run server.py`. Either way the server is started and connected, its tools are listed, and an interactive chat session begins. The script that does this is `client.py`.